Literal obedience can be expensive. When a prompt moves from an older Claude model to a newer one, for instance Claude Opus 4.8 to Claude Opus 5, the newer model carries out every demand exactly, adding tool rounds and text that raise the bill and leave accuracy flat. Look for a required sequence of steps, a homemade reasoning scratchpad, or phrases like "be maximally thorough" and "verify twice." These are over-specific instructions, originally written to compensate for the older model.